**Output quality of Claude's Excel, PowerPoint and PDF Skills**

Claude's Excel, PowerPoint and PDF Skills produce documents that the Claude Cookbook notebook "Claude Skills for financial applications" (October 15, 2025) describes as professional-grade. Its key takeaways say the files are immediately usable in business contexts. The documents in question include multi-sheet Excel models, executive and investment committee presentations, and PDF reports, all created with `claude-sonnet-5-5` through the Anthropic Python SDK.